**Practice questions on Claude's thinking features, with answers**

Thinking on Claude Platform means that Claude works through a problem in thinking blocks before writing its answer.

**1. A developer wants a fixed ceiling of thinking tokens set by hand. Which mode fits?**
Extended thinking, the manual mode. The developer sets `budget_tokens` on each request. Adaptive thinking is the alternative, where Claude judges per request whether thinking is needed and how much.

**2. Can any request skip up-front thinking?**
No. Turning off thinking is available only on the models that allow it.

**3. An agent calls three tools in sequence and should weigh each result before the next step. What describes this?**
Interleaved thinking, in which Claude thinks between tool calls about every result before it acts.

**4. Midway through a conversation, an application rewrites its system prompt. Does preserved thinking still let Claude use the earlier thinking blocks?**
It does not. Preserved thinking requires that nothing before those blocks has changed, and that includes the system prompt, the tools and the earlier messages. The other requirement is that the current model can read the blocks.

**5. A product manager asks for a one-line indicator of what Claude is working on while it thinks. Another asks for readable notes between tool calls. Is that one feature?**
It is two. The indicator corresponds to thinking titles, short status lines that stream during thinking. The notes correspond to progress updates, which Claude writes between tool calls and which come back as text while the reasoning stays hidden.